**Q: I gave a wrong answer while setting up the commercial-legal plugin. Where are my answers stored, and how do I fix one?**

Your answers live in the practice profile, a plain text file written by the plugin's setup interview (part of Anthropic's claude-for-legal repository):

```
~/.claude/plugins/config/claude-for-legal/commercial-legal/CLAUDE.md
```

For a quick change, such as a new fallback, a revised threshold or a name swap, edit the file directly. The interview can also be re-run:

```
/commercial-legal:cold-start-interview --redo
/commercial-legal:cold-start-interview --redo <section>
/commercial-legal:cold-start-interview --check-integrations
```

The first command performs a full re-interview, and the second re-interviews only one part. The third re-checks what is connected. For a single wrong answer, a direct edit or `--redo <section>` covers it.